# Questions and answers: client tools on the Claude API

**What does my application have to run?**
All client tools. Anthropic fixes their schemas, and execution is your job. The ones usable without a beta header are memory (`memory_20250818`), bash (`bash_20250124`), text editor (`text_editor_20250728` and `text_editor_20250124`), computer use (`computer_toolset_20260801`), browser use (`browser_toolset_20260801`) and the async tools feature's wait tool (`wait_20261101`).

**Why are there two text editor types?**
They serve different models. Requests to Claude 4 and later models use `text_editor_20250728`. Earlier models use `text_editor_20250124`.

**What makes computer use and browser use different?**
They are client toolsets. One entry in `tools` declares a whole fixed set of member tools, and calls to those members identify their toolset through a `toolset_name` field set to `computer` or `browser`.

**Can I give those toolsets to an agent in Claude Managed Agents?**
Not currently. They are Messages API tools. Claude Managed Agents supplies a built-in agent toolset of its own, along with MCP toolsets and custom tools.

**One turn contains three member calls. How should they run?**
Execute them in the order given. Multiple member calls within a turn make up a batch action.

**Does every result include `toolset_name`?**
No. Results for toolset members echo it, and results for other tools don't.

**I turned off a member. What if a call for it still arrives?**
Setting `enabled` to `false` for a member in the entry's `configs` object takes that member out of the tools Claude receives. Should a `tool_use` block name it regardless, respond with an error `tool_result`.